After asking Claude about a store account, a bike mechanic notices that the answer seems to cover fewer purchases than he remembers making there. He did not link that account himself; a brand linked it under his email.

Two rules of the Subtotal: For Shoppers plugin, which connects Claude to a shopper's purchase history from retail accounts linked through Subtotal, can explain the gap. First, accounts that a brand linked under the user's email show only the purchases that brand received. A purchase the brand did not receive does not appear for that account. Second, items marked sensitive are never included.

The mechanic should therefore read the results for a brand-linked account as the set of purchases that brand received, rather than as his full history with the store, and expect that anything marked sensitive is left out.